Having finished a Cloud Run prototype of a home-repair estimate assistant, a developer ships the production version on Google Kubernetes Engine (GKE). She blocks out a day to find the Kubernetes-specific settings she assumes Anthropic will ask for.

There are none to find when the cluster uses GKE Workload Identity. In Workload Identity Federation, Anthropic validates a workload's identity token and returns a short-lived Claude API access token. Once the Kubernetes service account is bound to a Google service account, the GKE metadata server supplies a Google-signed token like the one she saw on Cloud Run, or would see on Compute Engine. Three things carry over unchanged: the issuer `https://accounts.google.com`, the `email` claim, and the metadata URL from which the token is fetched. She configures the Anthropic side exactly as for those platforms. This holds for the bound setup, since pods that use the cluster's own issuer follow a different pattern.